**How to find a filing and fix its currency before extracting numbers**

These steps follow `references/sec-filings.md`, the SEC filings reference of the 3-statement-model skill in the model-builder plugin of anthropics/financial-services. They cover what happens before any figure is copied into a model template.

**Find the filing.** Use SEC EDGAR with this URL pattern, putting the company's ticker in place of `[TICKER]`:

```
https://www.sec.gov/cgi-bin/browse-edgar?action=getcompany&CIK=[TICKER]&type=10-K
```

For quarterly data, change the last parameter to `type=10-Q`.

**Work out the reporting currency.** Do this before extracting data. Check the cover page or header, then read the statement headers, which may say something like "in thousands of U.S. dollars", and review Note 1, the Summary of Significant Accounting Policies. The reference lists these common indicators:

| Currency | Indicators |
|---|---|
| US Dollar | $, USD |
| Euro | €, EUR |
| British Pound | £, GBP |
| Japanese Yen | ¥, JPY |
| Chinese Yuan | ¥, CNY, RMB |
| Swiss Franc | CHF |
| Canadian Dollar | CAD, C$ |

The ¥ symbol sits in two rows, since it is listed for both the Japanese Yen and the Chinese Yuan. Once the currency is known, set the model currency to match the filing, even when the filing is not in US dollars, and document it in the Assumptions tab.

**Open the statements.** Go to Item 8 in a 10-K or Item 1 in a 10-Q. From there, extract the Consolidated Statements of Operations, the Consolidated Balance Sheets and the Consolidated Statements of Cash Flows, and use the Notes to Financial Statements for schedule details.